A medicinal chemist at a small biotech company already works with Claude and wonders whether there is a ready-made add-on aimed at quantitative scientific work rather than general writing. She would prefer something she can attach to Claude herself.

The Claude marketplace has a plugin for this purpose called SandboxAQ. Its page is at claude.com/marketplace/plugins/sandboxaq, and the tagline under its name reads "Large Quantitative Models for scientific discovery." A plugin in the marketplace is an addition that can be attached to Claude, and the SandboxAQ page carries an "Add to Claude" link for that step. The chemist opens the SandboxAQ page in the marketplace and follows "Add to Claude," which opens in a new tab.